Before exploratory talks in which both companies will share plans, a product manager at an appliance maker receives a confidentiality agreement that binds only her side and lasts twelve years.

Either feature alone would earn the most serious rating from `triage-nda`, the NDA (non-disclosure agreement) screening skill in Anthropic's legal plugin. Claude classifies an NDA RED, for significant issues, when one or more listed problems appear. These include being unilateral when mutual is required, or running in the wrong direction for the relationship, and an unreasonable term: 10+ years, or perpetual without trade secret justification.

The same list covers missing critical carveouts (exclusions from confidentiality), especially independent development or legal compulsion. It also covers embedded non-solicitation or non-compete provisions, and exclusivity or standstill provisions without appropriate business context. RED means full legal review and no signature.